Nothing happened after the interrupt: the worker thread in a dynamic workflow run carried on as before. In Claude Managed Agents (beta) this is the expected outcome when the interrupt was addressed to a thread that belongs to a run, because such an interrupt has no effect. What an interrupt can stop is the agent's turn, and for that the `user.interrupt` must either name the primary thread in `session_thread_id` or leave that field out.